**Q: I'd guess the notes in a math-proof solo run only contain the lemmas that worked. Is that so?**

They cover more than that. The solo skill of the math-proof plugin tells Claude to record anything it settles in `DIR/notes.md`, the notes file in the run directory DIR. Its examples are a lemma and its proof, a reduction, a dead end together with why it is dead, and the precise statement now being attempted. Each item is to be written down before reasoning further. The skill also warns that writing to the notes is not finishing, so Claude should keep working after each write. If one of its messages is cut off, Claude is instructed to re-read the notes and continue from the last thing written there, never starting over.